**Worked example: interpreting outcomes and timing in a Managed Agents session**

Suppose that two `define_outcome` events were sent to a session in the Claude API's beta Managed Agents interface (sessions are created with `POST /v1/sessions`). Each event names something for the agent to produce, and a grader evaluates the work. The fragment below uses made-up values.

```json
{
  "status": "terminated",
  "stats": {"active_seconds": 310.5, "duration_seconds": 900.0},
  "outcome_evaluations": [
    {"type": "outcome_evaluation", "outcome_id": "outc_example1",
     "description": "A changelog for the release", "iteration": 2,
     "result": "satisfied", "completed_at": "2026-03-01T10:05:00Z",
     "explanation": "Every merged change is listed."},
    {"type": "outcome_evaluation", "outcome_id": "outc_example2",
     "description": "A passing test run", "iteration": 0,
     "result": "failed", "completed_at": "2026-03-01T10:12:00Z",
     "explanation": "The repository has no test suite."}
  ]
}
```

Two events produced two entries, each with an `outc_` ID that the server generated and a `description` of the deliverable. Because `iteration` is 0-indexed, the changelog finished on its third revision cycle and the test run on its first.

Each `explanation` is the grader's most recent verdict text. For the satisfied changelog it gives the reason the criteria are met, and for the failed test run it gives the reason the outcome cannot be recovered. Had the latest verdict been the intermediate `needs_revision`, the field would have described what was missing. The field can also be null.

In `stats`, 310.5 is the cumulative time in `running` status, with idle time left out. The 900 seconds are elapsed time since creation, and that figure is frozen at the final update because this session is terminated. With concurrent threads, `stats.active_seconds` sums each thread's own active time, whereas `usage.active_seconds` counts overlapping activity once.